On third-party (3P) deployments of Claude Desktop, a user who last worked in Chat gets the home composer in Chat mode at the next launch, and a user who last worked in Cowork gets Cowork mode; the app formerly always started with Cowork. Organization plugin hooks also run in Chat, matching Cowork. Both behaviors came with v1.52386.0, released on 2026-09-10.